**WSL is already running on my Windows PC for other projects. Does that get me Claude's `ant` tool, and any catches?**

It does. Open a shell in Windows Subsystem for Linux (WSL) and run the same curl installer that macOS and Linux users run for `ant`, the command-line tool for the Claude API:

```bash
curl -fsSL https://platform.claude.com/install/ant.sh | sh
```

The catch is where your program runs afterwards. If you sign in with `ant auth login` inside WSL, execute your code inside WSL as well, so that it finds the sign-in. For example, start your Anthropic SDK script from the WSL shell, not from the Windows side.